When building an incident timeline from Claude Platform organization webhooks (beta), note that the event timestamp marks Anthropic's first delivery attempt. It doesn't tell you when a customer-managed encryption key broke or came back, nor when a customer-owned storage bucket was checked. Your parser should also accept fractional seconds, as in `2026-12-02T06:41:19.305127Z`. The field that carries this first-attempt time is `created_at`, and it has this meaning in both `external_key` and `external_storage` events.